An advisor's acceptance of a current-against-proposed comparison also serves as consent to save the proposed book as a portfolio of its own. For that reason the offer itself has to state that the proposed book goes into the advisor's library under a given name and that Claude can't delete it afterwards. Saying yes starts Step 4b, which runs the comparison. This is how the portfolio-rebalance-review skill in Anthropic's Claude for Financial Advisors plugin handles its Advisor Center comparison offer.